**Decision guide: where a piece of team knowledge belongs in Claude Code**

Claude Code loads `CLAUDE.md`, the project instruction file, into every session. Two other locations hold knowledge that is needed less often, and three questions decide which one fits.

**Does the rule apply to only one part of the codebase?** Put it in a Markdown file under `.claude/rules/` and give it a `paths:` filter in the frontmatter. The rule then loads only when Claude is working in that area. A file named `.claude/rules/api.md` that starts like this loads for TypeScript files under `src/api/`:

```markdown
---
paths:
  - "src/api/**/*.ts"
---
- Every new endpoint needs an entry in openapi.yaml, CI fails without it
```

**Is it a procedure or a body of team knowledge?** Write a skill, saved at `.claude/skills/<name>/SKILL.md`. Your release process, your incident runbook and your preferred style for API docs are good candidates, because no model can know them however capable it is. Skills cost less context than `CLAUDE.md` for this material. When Claude is allowed to start a skill on its own, each session shows it the name and description, and it reads the full file only when the task calls for it. Apply the same filter you apply to `CLAUDE.md`, and leave out anything Claude can find by itself.

**Does the procedure have side effects?** Add `disable-model-invocation: true` to the frontmatter of `SKILL.md`. Claude can then no longer start the skill. A skill at `.claude/skills/release/SKILL.md` with `name: release`, a `description` and that flag runs only when you type `/release`.